**What a Claude Academy enrollment record tells you**

Who enrolled is in `actor`, and which course is in `course_id` and `course_title`. How far the member got is in `status`. The timestamps are `created_at`, `updated_at` and `badge_issued_at`. The record identifies itself with `id` and with `type`, whose value is `"academy_enrollment"`. Together these nine fields form a `BetaAcademyEnrollment`. The Claude API's beta List Academy Enrollments endpoint, `GET /v1/organizations/academy/enrollments`, returns them in a `data` array next to a `next_page` token. Callers must be Claude Enterprise organizations without HIPAA readiness enabled; Claude Platform (Claude Console) organizations are excluded.